**Deciding where an instrument field belongs in ASM**

Converting instrument output to the Allotrope Simple Model (ASM) means choosing, for every field, whether it sits in a nested document or directly on the measurement record. One way to settle this is to ask what the field is about. Four answers are possible: it concerns the sample being measured, it is an instrument setting, it is a measurement value, or it names a transfer operation type. That four-way question is the "Quick Reference: Nesting Decision" in the Field Classification Guide, a reference file of the instrument-data-to-allotrope skill in the bio-research plugin (anthropics/knowledge-work-plugins).